**Q: Reviewing a PR that adds Claude structured outputs. I know schemas have complexity limits. What else do the rules cover?**

Three more areas. Structured outputs make Claude's response follow a JSON schema sent in `output_config.format`, and beyond complexity limits, the schema rules address which JSON Schema features are supported, the order of properties, and schema compilation.

If the PR sends a raw schema as plain JSON, a few checks are concrete. Confirm that no unsupported feature remains, because one causes a 400 error. Look for keywords from outside JSON Schema, such as OpenAPI's `nullable`, and have them removed. Finally, verify that each object, nested ones included, sets `additionalProperties` to `false`, as this one does:

```json
{
  "type": "object",
  "properties": {"ticket_id": {"type": "string"}},
  "required": ["ticket_id"],
  "additionalProperties": false
}
```